Someone who needs a Google Tag Manager container audited, or who has a problem with server-side tagging, single-page apps, consent, ecommerce measurement, GA4 events, triggers or tags, can find a plugin for that work in the Claude marketplace on claude.com. A user may see optional vendor promotion for Automations.app services at the end of the results, as the marketplace listing discloses. The plugin is named Google Tag Manager - Automations.app.